# Change request: stop long-term Amazon Bedrock API keys across one AWS account

**Goal.** IAM users in the production account should no longer call Claude in Amazon Bedrock with long-term bearer tokens. A bearer token, which AWS names an Amazon Bedrock API key, replaces request signing. The long-term type lasts until its expiration date, or indefinitely if it has none.

**Proposed policy.** The policy has two Deny statements, because one token is accepted by both Amazon Bedrock endpoints and each endpoint names its own IAM action and condition key.

| Statement | Denied action | `Resource` | `StringEquals` condition |
| --- | --- | --- | --- |
| For `bedrock-mantle` (Messages API) | `bedrock-mantle:CallWithBearerToken` | `*` | `bedrock-mantle:bearerTokenType` equals `LONG_TERM` |
| For `bedrock-runtime` (`InvokeModel` and `Converse`) | `bedrock:CallWithBearerToken` | `*` | `bedrock:bearerTokenType` equals `LONG_TERM` |

Reviewers should check the prefix in the second row. It is `bedrock:`, which is shorter than the endpoint's name.

**Attachment point.** The account is a member account in AWS Organizations, so the policy goes on as a service control policy (SCP). An SCP there blocks the long-term tokens of every IAM user in the account, including users created afterward.

**Rejected alternative.** Attaching the policy to individual IAM users blocks only the tokens of those users. The Amazon Bedrock console creates a new IAM user for each long-term token, so tokens generated there later would belong to users without the policy.

**Out of scope.** The policy denies calls made with long-term tokens and does not prevent anyone from generating them. Policies that control generation are covered in the Amazon Bedrock User Guide under "Control permissions for generating and using Amazon Bedrock API keys."